An application that builds its summarization call by copying a normal Claude API request may find the call rejected. Check whether the copy brought along `stop_sequences`, `output_config.format`, or a `tool_choice` of type `tool` or `any`. None of these is accepted together with the `compaction` field, which marks the call as an on-demand compaction request under the `compact-2026-09-04` beta. Removing them from that request avoids this rejection.